Staging logs for a pharmacy refill assistant show nothing but successful Claude API calls, and the lead developer wants to release it to handle real prescriptions. The company has a zero data retention (ZDR) arrangement and a Business Associate Agreement (BAA) with Anthropic.

Those logs don't answer the coverage question. ZDR eligibility and BAA coverage are separate, and a ZDR arrangement doesn't block a feature that the BAA leaves uncovered. A request can therefore succeed while using a feature that must not receive protected health information (PHI).

Before PHI goes through any feature, she should look it up in the HIPAA Implementation Guide at https://trust.anthropic.com/resources, which shows what is covered and gives configuration and compliance requirements. The feature eligibility tables are not enough alone. Her signed BAA is the official source of truth for which features are covered.